**Our Workspace admin clicked Finish on the Claude Console app an hour ago, and I still hit Google's "Access blocked" page. Did they get something wrong? We're on Claude Models on Google Cloud (Anthropic managed).**

Not necessarily, since one hour is well inside the possible delay. When an administrator allows the Claude Console app in the Google Admin console, the changes can take up to 24 hours to take effect. Try **Open Claude Console** on the Claude page in the Google Cloud console again later. While you wait, the administrator can confirm that the app's **Scope** includes your organizational unit, either through the top unit, which covers everyone, or through the units selected individually.